**`/claude-for-msft-365-install:bootstrap`**

`/claude-for-msft-365-install:bootstrap` builds a bootstrap endpoint for the Claude Office add-in. The bootstrap endpoint is what an admin hosts in order to give the add-in per-user MCP servers, skills, or dynamic config, and the add-in has to be pointed at it. The command belongs to Anthropic's `claude-for-msft-365-install` plugin in the `anthropics/financial-services` repository and is run inside the session once the plugin is installed.